**Q: In the marketing plugin's competitive-brief skill, isn't "reframing" a category the same thing as "winning" it?**

No, Anthropic's competitive-brief skill, in the marketing plugin of `anthropics/knowledge-work-plugins`, treats them as separate category strategies. Reframing the existing category means changing how buyers evaluate it so that the evaluation favors your strengths. Winning the existing category means competing directly on criteria that are already recognized and out-executing the competition. The first changes how the category is judged, while the second accepts the recognized criteria as they stand. A third option inside an existing category is to niche within it, which the skill defines as owning a specific segment, use case or audience. The remaining strategy on its list of four is creating a new category.